`max_uses` is an optional parameter of the web fetch tool in the Claude Messages API that limits how many web fetches happen in a single turn. There is no default limit, so the cap exists only when the parameter is set. Failed fetches count against it. This definition allows ten:

```json
{
  "type": "web_fetch_20250910",
  "name": "web_fetch",
  "max_uses": 10
}
```